Claude Code's self-hosted Agent Proxy refuses to send session requests to certain address ranges. It refuses loopback addresses on its own machine, link-local addresses, known cloud metadata addresses, and other special-purpose ranges. Those include `198.18.0.0/15` and the IPv6 ranges that embed an IPv4 address: NAT64, 6to4, and Teredo. Private address ranges are not refused. The proxy connects to them, so sessions can call hosts inside your network.